`MAX_BYTES = 1_000_000` is the file-read cap in the example from Anthropic's `build-mcpb` security reference, which tells local MCP servers to cap everything unbounded. For a larger file, the tool returns a size notice and only the first `MAX_BYTES` bytes:

```typescript
const MAX_BYTES = 1_000_000;
const buf = await readFile(path);
if (buf.length > MAX_BYTES) {
  return {
    content: [{
      type: "text",
      text: `File is ${buf.length} bytes — too large. Showing first ${MAX_BYTES}:\n\n`
            + buf.subarray(0, MAX_BYTES).toString("utf8"),
    }],
  };
}
```

The reference applies the same principle to directory listings, by capping entry count, and to search results, by capping matches.